**Which failures are safe to try again**

Lucía's room booking tool gives the same "do not retry" message for every API error. A receptionist who gave a wrong room number is told to check on a booking that never existed.

An MCP tool that changes data should separate the cases. A status code of 500 or higher means the API failed, possibly after saving the booking, so Claude shouldn't retry. For this `book_room` tool, a 404 means the room doesn't exist and nothing was booked, so Claude can safely try again with the right ID. With the MCP Python SDK, each case raises its own `ToolError`, which marks the result as failed:

```python
if response is None or response.status_code >= 500:
    raise ToolError(
        "The booking may or may not have gone through. "
        "Do not retry or book another room. Ask the person to check."
    )
if response.status_code == 404:
    raise ToolError(
        f"No room has the ID {room_id}. "
        "Call find_available_rooms to look up the room's ID."
    )
```

Here `response` is `None` when the API didn't reply.